# Decision Guide: Where Each Authority Rule Goes in the litigation-legal Risk Calibration

In-house counsel setting up the litigation-legal plugin (anthropics/claude-for-legal) with the `/cold-start-interview` skill reach Pillar 1, Risk calibration. If they share no risk-calibration document, the skill walks six topics: risk appetite, severity × likelihood, materiality thresholds, settlement authority, plain-English escalation and insurance profile. This guide sorts a company's rules among the last four.

**If the rule says when a matter must be reserved, disclosed or reported upward,** it belongs under materiality thresholds. That topic covers the reserve trigger, the disclosure trigger, the board/audit committee and escalation to the general counsel only (GC-only). A reserve memo template or disclosure checklist can be shared here as a seed document, an example for Claude to read.

**If the rule sets approval levels for settling,** it belongs under settlement authority, which records the dollar ladder. Exceptions go here as special carve-outs; the skill's example is structural relief, which requires the board regardless of dollar amount.

**If the rule names who takes a matter beyond the counsel's own authority,** it answers the plain-English escalation question. The situations given are a settlement offer above the counsel's band, a demand they can't answer alone and a hold decision that needs the GC. A name, a role or "I decide myself" are all valid replies.

**If the rule concerns coverage,** it goes in the insurance profile, which lists the lines in force (D&O, EPL, Cyber, GL/E&O) with carriers, limits, retentions and the tendering protocol.

**If no risk-calibration memo was uploaded,** the pillar closes with Claude instructed to offer a standalone memo setting out the risk calibration and authority ladder, which the counsel can share and maintain.